Picture a `search_orders` tool that gains a date filter midway through a Claude API conversation. Sending its full revised definition under the same name replaces the tool starting at that message. Should the request be retried and the very same definition sent a second time, the repeat has no effect. Both outcomes belong to the `tool_addition` block, placed in an appended `role: "system"` message under the `inline-tools-2026-09-15` beta. The replacement has to remain the same type of tool, since reusing a name across types is a 400.